Context retention policies, in Anthropic's "Zero Trust for AI Agents" guide, limit how long sensitive context persists in an agent's memory. The guide recommends applying time-to-live values and automatically expiring unverified memory, so that poisoned content cannot stay active indefinitely. High-risk context, with external inputs and unverified tool outputs given as examples, should get shorter retention periods, which the guide says reduces exposure without disrupting core operational data.